A statistical geneticist investigating variants associated with early onset Alzheimer's disease needs to know which genome wide association studies (GWAS) bear on PSEN1 and how their findings compare. The geneticist can ask Claude, "Do you have any GWAS evidence for PSEN1? What studies are there?" The reply can list PSEN1-containing studies and credible sets with publication links, study metadata and variant-level detail, all open to follow-up queries. Claude's Open Targets connector makes this possible.